**I was taught never to parse error message strings. Are there Compliance API responses where I have no choice?**

Yes, a few, and the 503s from the local session endpoints are one such case (local sessions run on users' machines). Four separate conditions arrive with status 503 and type `overloaded_error`, so `error.type` cannot separate them. The message text can:

- "index is temporarily unavailable": session listings are briefly down.
- "Captured content": transcript content cannot be returned right now.
- "retention overrides": a retention or data-handling setting could not be evaluated yet.
- "tags of one or more sessions": the session's tags cannot be read.

Each one calls for different handling. For most other Compliance API errors, keep matching on the HTTP status and `error.type`, which are part of the API contract, while messages might be reworded over time.